The metadata file `waypoints/02_protocol_metadata.json`, written in Step 2 (Protocol Foundation) of the clinical-trial-protocol skill in anthropics/healthcare, tracks how far the protocol has progressed. It sets the overall status to "foundation_complete", marks Step 2 as "completed" and leaves Steps 3 and 4 as "pending". Two arrays list the finished protocol sections, 1 to 6, and the outstanding ones, 7 to 12:

```json
{
  "protocol_status": "foundation_complete",
  "step_2_status": "completed",
  "step_3_status": "pending",
  "step_4_status": "pending",
  "sections_completed": [1, 2, 3, 4, 5, 6],
  "sections_pending": [7, 8, 9, 10, 11, 12]
}
```